A developer is adding an assistant to a warehouse scheduling tool, using Claude Fable 5.1 (`claude-fable-5-1`). Her team lead asks how the model was tested for safety and what Anthropic decided about releasing it. So far she has only the specifications, such as the 1M-token context window and 128K maximum output, and these do not answer the question.

The document she needs is the system card for Claude Fable 5.1 and Claude Mythos 5.1. It covers two subjects for both models: the safety evaluations and the deployment decisions. Those line up with the two halves of her lead's question.

She can send him https://www.anthropic.com/claude-fable-5-1-mythos-5-1-system-card. It helps to mention that Claude Mythos 5.1 appears in it too; that model has the same capabilities and is offered only to organizations verified through Anthropic's verification programs.